During code review at a print-on-demand company, a reviewer flags a function that uploads customers' artwork specifications over raw HTTP. The neighbouring functions, which manage agents and sessions, all send an `anthropic-beta` header, and this one sends none. He suspects an oversight.

The function is correct. On Claude Platform, the Files API and the Skills API are out of beta, and neither needs an `anthropic-beta` header. A version header and an API key are still required:

```
anthropic-version: 2026-10-21
x-api-key: <key>
```

The key may be sent as `Authorization: Bearer <key>` instead. The neighbouring functions differ because they call Claude Managed Agents endpoints, which require `anthropic-beta: managed-agents-2026-04-01`. Memory store endpoints are a third case and use `agent-memory-2026-07-22`. A project that mixes these APIs therefore sends some requests with a beta header and its Files and Skills requests without one.